# Thinking about tool results: interleaved thinking on Claude Sonnet 5.5

Extended thinking exposes the reasoning that Claude does before it answers. On Claude Sonnet 5.5 (`claude-sonnet-5-5`) thinking is adaptive, and the model may think ahead of its first tool request and again once it has read what a tool returned. The second behavior is known as interleaved thinking, and no beta header is required for it.

In the Claude Cookbook's tool example, written with the Anthropic Python SDK, the request that delivers tool results reuses the thinking settings and tool definitions of the opening request. `MODEL_NAME` is `"claude-sonnet-5-5"`, `MAX_TOKENS` is 16000, `EFFORT` is `"xhigh"`, and `full_conversation` holds the history including the results:

```python
response = client.messages.create(
    model=MODEL_NAME,
    max_tokens=MAX_TOKENS,
    thinking={"type": "adaptive", "display": "summarized"},
    output_config={"effort": EFFORT},
    tools=tools,
    messages=full_conversation,
)
```

The `display` value matters for visibility. On this model it defaults to `"omitted"`, which returns thinking blocks with empty text, whereas `"summarized"` returns a readable summary. Adaptive thinking may also skip thinking altogether on easy requests at lower effort.

The example asked whether an outdoor dinner in Paris should move inside. A mock weather tool returned `{'temperature': 65, 'condition': 'Rainy'}`, and the reply to the follow-up call opened with a second signed thinking block, placed ahead of the answer text. In it, Claude Sonnet 5.5 judged the reading to be sparse and planned to be upfront about its limits while still giving practical advice. The answer advised hosting indoors and admitted that the tool supplied no hourly forecast, rain chances or wind.